**Separating threads in a multiagent session**

With multiagent orchestration on, a Claude Managed Agents session can have several threads, and a turn on one thread can even be nested inside a turn span of another. Reading just one of them in order takes two steps in your observability platform. First, group the OpenTelemetry spans by session thread ID. Second, sort them by start time so they read like a transcript. The session thread ID is stored in the attribute `gen_ai.conversation.id`.